The default `.claude/hillclimb/<flow>/` layout is meant for starting fresh. When eval hill-climbing (iteratively changing a Claude-powered app and rerunning a fixed eval) begins in a project that already has a results directory and file layout from a prior eval, that existing setup is kept. What matters is the per-case data every run produces: the full transcript, `model`, `usage` and the grade dict. All four must come from the same model call.